A developer watching a Claude Managed Agents session iterate toward an outcome (a defined end result scored by a grader against a rubric) usually wants to see both the work and the grading. The session's event stream carries each. Messages, tool use and similar activity come through as `agent.*` events. Loop counts and the grader's feedback process come through as `span.outcome_evaluation_*` events, which a session without an outcome never emits. Managed Agents is in beta under the `managed-agents-2026-04-01` header.